With time to build only a small dashboard this quarter, a security analyst at a publishing house has to pick which numbers to track first for the company's AI agents.

Anthropic's Zero Trust for AI Agents guide names two and says to instrument them "before anything else." Dwell time is the span from when an anomaly occurs to when a human becomes aware of it. Coverage is the fraction of alerts that get investigated.

The guide gives two reasons for the priority. These are the two metrics that AI automation has the greatest leverage to move, and they matter most when exploit windows shorten. To compute them, the analyst needs the time each anomaly occurred, the time a person became aware of it, and the count of alerts investigated out of all alerts raised.